**Q: We don't run our own cluster. So big Claude Science jobs are off the table for us, correct?**

Not necessarily. Anthropic's June 30, 2026 beta announcement lists two destinations for large analysis jobs in Claude Science, its app for research work. One is the lab's own HPC (high-performance computing) cluster, with the connection made over SSH. The other is the user's Modal account. A group with no cluster but with a Modal account can therefore have Claude submit the job there. In both cases the job goes to compute the lab already uses, and for these large analyses Claude drafts a plan and asks before reaching new resources.